The IPGeolocation.io MCP Server includes seven IP and lookup tools among its 16: `lookup_ip`, `bulk_lookup_ip`, `get_my_ip`, `lookup_company`, `lookup_currency`, `lookup_network` and `lookup_asn`. The server is the official MCP server from ipgeolocation.io and is listed as a plugin in the Claude marketplace on claude.com.